`settings.reply_mode` appears in the schema of the Anthropic Terraform provider's `anthropic_beta_claude_tag_slack_workspace` resource and describes how Claude takes part in a channel. Its four modes are `automatic`, `mention_only`, `always_awake` and `thread`. Although the workspace schema lists it, only a channel takes a reply mode. An update of a workspace that sends a value is refused, while an update that sends null changes nothing.